**Germline or somatic variants, and ATAC-seq read length**

Somatic variant calling uses mutect2 and germline variant calling uses haplotypecaller, both chosen as the tools option of the nf-core sarek pipeline. An ATAC-seq analysis with nf-core atacseq has a different setting, read_length, with four listed values: 50, 75, 100 and 150. These are the options that Claude confirms with the user under the nextflow-development skill, which Anthropic's knowledge-work-plugins repository carries in its bio-research plugin.